**My nightly job never looks at a day twice, since Compliance API activities are timestamped. Will it catch every cloud session deletion?**

It will miss some. A `ccr_session_deleted` activity, which records the deletion of a session in the cloud, can reach the Activity Feed hours or days after the Compliance API or your retention policy deletes the session's chat. Its `created_at` still shows the deletion time, so it lands in a window you already processed. Query older windows again and deduplicate on `id`:

```bash
curl --fail-with-body -sS -G \
  "https://api.anthropic.com/v1/compliance/activities" \
  --data-urlencode "activity_types[]=ccr_session_deleted" \
  --data-urlencode "created_at.gte=2026-04-01T00:00:00Z" \
  -H "x-api-key: $ANTHROPIC_COMPLIANCE_ACCESS_KEY" \
  -H "anthropic-version: 2026-10-21"
```

Sessions removed because a user deleted a scheduled task never get this activity, however far back you look.